Half of a streamed answer has reached the client when the requested model refuses. On the Claude API, a second model can then finish the reply, working from the first model's `text` blocks and nothing else. Other block types remain in `content` unread, although Resumable Messages, if enabled, applies different rules about what remains. The client sees the open block close and a `fallback` block appear, while the earlier `message_start` still shows the requested model. This behavior belongs to the server-side fallback beta, and it may not occur for a request that has a schema.